**Answering a board question without opening five exports**

A startup founder whose company bills through Sequence gets a message the evening before a board meeting: how much did the company invoice, and how much is still unpaid? Normally she would click through dashboards, download exports and piece the answer together in a spreadsheet.

The Sequence connector for Claude addresses this problem. It appears in the Claude marketplace with the description "Billing, invoicing, and revenue data tools for Sequence." The connector lets Claude work with a user's Sequence billing and revenue data, so the user can answer revenue and billing questions in plain language instead of navigating dashboards and exports.

To use it, she selects "Add to Claude" on the Sequence marketplace listing and then types her billing question to Claude in ordinary words.